**Text that looks fine but still gets refused**

Arman runs a translation-review MCP App in Claude for a publishing house. Editors paste in passages from typeset files, and some short, ordinary-looking passages are refused when the app asks Claude to check them. On inspection, the pasted text holds soft hyphens and zero-width spaces that don't show on screen.

A message sent with `app.sendMessage` from an MCP App should leave out invisible characters such as these, or Claude can refuse it. The exception covers characters that Claude recognizes as part of an emoji or a writing system; Persian, Hindi, and Thai are examples of such writing systems. Arman has his view script remove the stray soft hyphens and zero-width spaces from the English passages before it calls `app.sendMessage`. In the Persian passages, he keeps the invisible characters that belong to the writing system.